**Q: What if the security search itself errors out?**

When the analytics platform refuses the search or answers with an error in place of the resolutions, no position can be keyed, so there is no portfolio to build. The portfolio-rebalance-review skill in Anthropic's Claude for Financial Advisors plugin tells Claude not to ask for a save in that case, not even as an offer that waits for the search to work. Claude is to proceed as it would for a failed write, which means reporting what the platform said, skipping the analytics and keeping the data gathered in Step 1. Step 6's close names the failed search as the reason the analytics are out of the review.